Occasionally a TypeScript program must inject one particular Anthropic API key into its client. Only then should the key be passed to the SDK constructor:

```typescript
const client = new Anthropic({ apiKey: "your-api-key" });
```

For local development, avoid hardcoding a key and let the SDK find credentials itself. It can use the `ANTHROPIC_API_KEY` variable, the `ANTHROPIC_AUTH_TOKEN` variable, or a profile from `ant auth login`. The call that resolves credentials from the environment in this way is plain `new Anthropic()`.